**Closing out a customer-owned storage incident**

Whether Anthropic has to recover data from a bucket's failure period is something the Anthropic account team confirms, and they can do so once the organization tells them the bucket is working again. For a bucket used as customer-owned storage with the Claude API, the moment to send that message is visible in the Admin API. Get the bucket with the `anthropic-beta: efs-2026-10-01` header, and contact the team when `status.healthy`, the result of the latest check that reached one, reads `true` after the failure.